The `type` field on each content block is what code should use to pick out parts of a Claude Haiku 5.5 response in the Messages API. Position is unreliable, because Claude Haiku 5.5 can open a response with thinking blocks even if the request never set `thinking`. Code that uses tools has a second duty: when it returns tool results, it passes the `thinking` blocks back without modifying them.